**I assumed `message.content()` in the Anthropic Java SDK would give me Claude's answer as a String. Am I wrong?**

Yes, `message.content()` holds content blocks, which are the pieces that make up a Messages API reply, so you iterate over them. Each block has a `text()` accessor that returns an optional value, and `ifPresent` runs your code for the blocks that are text:

```java
Message message = client.messages().create(params);
for (var block : message.content()) {
    block.text().ifPresent(textBlock -> IO.println(textBlock.text()));
}
```

Notice that `text()` appears twice with different meanings. `block.text()` yields the optional text block, and `textBlock.text()` yields the words Claude wrote. The Java quickstart, which uses this loop, requires JDK 25 or later.